**I'm new to merchandising planning. In the forecasting pilot from Anthropic's retail guide, what would the AI actually produce, and does it act by itself?**

It produces recommendations, and people decide what to do with them. In the demand forecasting and inventory optimization pilot described in Anthropic's Enterprise AI Transformation Guide for Retail, systems analyze sales patterns, seasonality, trends and external factors. From that analysis they generate inventory recommendations of five kinds: demand forecasts by SKU (an individual stocked item), store and region; replenishment timing and quantities; markdown optimization; forecasts for new products; and seasonal plans. Human buyers and planners review those recommendations before any action is taken, so the system does not act on them alone.